A fleet-maintenance assistant uses Claude with a parts-lookup tool, and during testing that tool threw exceptions on six cases. The script logged them as ordinary result rows. After the tool was fixed, resuming the run did nothing, because those six looked finished.

Resume treats any row at a `(case, rep)` key, meaning one input and one repetition of it, as done. Harness failures such as tool exceptions must therefore stay out of that slot in `results.jsonl`, or they will never be re-run. An eval runner for a Claude app can write them to an errors sidecar, `errors.jsonl`. The sidecar is append-only across resumes, with a `(case, rep)` appearing once per failed attempt, so a case that fails twice has two lines. When a later attempt succeeds and lands in `results.jsonl`, that row supersedes the error lines.